"Why won't it let me launch?" asks the founder of a bookkeeping tool that sorts expenses with Claude. Her named testers have linked their organizations and been charged for their own usage, and she wants any eligible customer to be able to do the same.

Her app uses Linked billing, part of the Claude Platform OAuth beta. It opens to customers by being published, which needs the Admin role and begins with **Submit for review** on the app's page in the Claude Console.

Two things can stop her at that point. The Console won't publish while any tab of the app holds unsaved changes, so a half-finished edit on the **Appearance** or **Settings** tab has to be saved first. Publishing is also impossible until client authentication is set up for the app. With both handled, she clicks **Submit for review** and works through the dialog box.